**File operations instead of a key-value store**

The simplest agent memory is a key-value store with `save` and `load` methods. First-party memory on the Claude API is richer than that: Claude works with files and directories, which it can list, read, write, modify in place, rename and remove. The developer's application executes these requests against its own storage. The tool that provides this file-based memory natively is named `memory_20250818`.